**Q: To use the Playground plugin for Claude, do I just type a slash command and then say what I want?**

That's correct. You invoke the Playground plugin's skill with `/playground` followed by what you want to explore, and it generates a playground, an interactive explorer in a single HTML file. For example:

```
/playground create a playground for button design styles
```

The plugin's Claude marketplace listing suggests four prompts to try:

- "create a playground for button design styles"
- "build a SQL query explorer for my users table"
- "make an interactive concept map for machine learning fundamentals"
- "create a diff review tool for my PR changes"

Each one is a plain-language request naming the subject to be explored.